**Counting setup link submissions and their results**

A tally of Claude Tag credentials that people sent for approval through claude.ai setup links needs three Activity Feed event types. Count submissions with `ccr_agent_proxy_provisioning_link_submitted`. Approvals don't have the word "approved" in their event name, so count them with `ccr_agent_proxy_provisioning_link_enabled`. Rejections are recorded as `ccr_agent_proxy_provisioning_credential_rejected`. The feed records changes only while the Compliance API is on for the organization. Claude Tag's API is a beta limited to Claude Enterprise organizations.